Every message that a payroll software company sends to its database agent begins with the same pasted paragraph: "Act as a careful reviewer of SQL migrations." The developer would like to state that role once.

In Claude Managed Agents, the role belongs on the agent object as its system prompt. With the TypeScript SDK, pass a `system` string to `client.beta.agents.create`, next to `name`, `model` and `tools`:

```typescript
const agent = await client.beta.agents.create({
  name: "Migration Reviewer",
  model: "claude-opus-5-6",
  system: "You are a careful reviewer of SQL migrations.",
  tools: [
    {
      type: "agent_toolset_20260401",
      default_config: { enabled: true, permission_policy: { type: "auto" } },
      configs: [
        { name: "web_fetch", enabled: false },
        { name: "web_search", enabled: false },
      ],
    },
  ],
});
```

Agents are persistent, so this call belongs in setup and not in the request path. Store `agent.id` and pass it to each later `sessions.create`. One session can override `system` for itself alone through the `agent_with_overrides` form of `agent`.